A tram operator's monitoring team stamps extra request headers on its agents' model traffic, sends traces to a collector, and has a log-export variable set in the server's environment. Nobody remembers who added what, and an upgrade is scheduled.

Self-hosted Claude Managed Agents 0.20.0 calls for a check of headers and telemetry on any deployment that has one of these:

- `inference.headers` in the server settings
- exported traces
- the `OTEL_LOGS_EXPORTER` variable

One of the three is enough to need the check, and the tram operator has all of them. Skipping it risks three outcomes: the server might not start, it might export its log, or its MCP and model calls might be rejected. Server settings sit under `server.config` on Kubernetes or in `compose.config.yaml` on Docker Compose. Do the review before the maintenance window.